SharePoint, Teams, the ERP, the CMMS and the quality system gain no new writer when a plant's dashboards go live. Those pages sit in an artifact store owned by the user's Claude account, so publishing one does not count as writing to M365 or any system of record. This is how Anthropic's Claude for Manufacturing plugin treats its live dashboards, leaving the M365 read-only rule in `artifact-style.md` exactly as it was.